**Our code channel already had a model when it started. Surely that counts as configured, so why did my first Claude Tag API change log `is_virtual`?**

It doesn't count. In a `ccr_agent_updated` Activity Feed event, `is_virtual` in `updated_fields` means nobody had stored a setting or attached a Bundle on that channel or workspace before your API request. For that test, Claude Tag ignores two things that look like settings. The first is the starting model of a code channel, meaning a Slack channel started from another channel. The second is a reply mode that a person picked in Slack, even when a read returns it. The Claude Tag API is a beta for Claude Enterprise organizations.